A paralegal moving from a deal team to a disputes team is asked to check a spreadsheet that maps the parts of a fraud count to evidence. She recognizes the hidden source columns and the blank `Verified` column from her earlier document reviews and wonders whether the resemblance is deliberate.

It is. The `/claim-chart` skill in Anthropic's claude-for-legal `litigation-legal` plugin describes a claim chart or element chart as "a specialized tabular review." It builds on the cell-level citation and verification-state pattern of the `corporate-legal:tabular-review` skill. In the spreadsheet output, each evidence column is paired with a hidden source column holding the verbatim quote and pin cite, cells are color coded by state, and each evidence column has a `Verified` column that stays blank until a reviewer marks it. In civil mode, white means `supported`, yellow `partial` or `disputed`, orange `needs-discovery`, and red `gap`.